The Claude Customer Support Agent quickstart uses Amazon Bedrock for Retrieval-Augmented Generation (RAG), drawing on knowledge bases for context during conversations. Setting this up has three prerequisites on the AWS side. The developer needs an AWS account with Bedrock access, has to create a Bedrock knowledge base in the desired AWS region, and has to index documents or sources in that knowledge base.